While building an eval runner for a Claude-powered choir-repertoire suggester, a developer adds a flag that skips saving transcripts for held-out cases. Her reasoning is that a file that does not exist cannot leak into the next prompt change.

Eval hill-climbing, the loop of changing an app and re-scoring it on a fixed eval, places that wall somewhere else. Cases are split into train (read while iterating) and test (held out for the score that counts). Every case's transcript, test included, is written to `vN/traces/<id>_rep<k>.json` in the round's directory, because the report and the before/after pairs need the test traces. The separation is enforced at hand-off: the Analyze step, which proposes the next change, is passed only the train files. She should remove the flag and filter what goes to Analyze instead.